Korean companies are shifting fast from AI testing to using AI across their businesses, and reseller partners, who know their industries and customers well, receive training and support so that more organizations in Korea can adopt Claude with confidence. This view of the Claude Partner Network reseller program came from Anthropic's Representative Director of Korea, KiYoung Choi.